`rerank-3` is the Voyage AI by MongoDB reranker with the highest accuracy, and it is recommended for most applications. A reranker takes a query and a list of documents and returns the documents ranked by relevance to the query. `rerank-3-lite` does the same job but is optimized for latency and cost. The previous generations are `rerank-2.5` for `rerank-3` and `rerank-2.5-lite` for `rerank-3-lite`. All four have a 32,000-token context length and are called with `rerank()`.